**When the provider lacks Sonnet 5 or a policy excludes it**

Auto mode in Claude Code still has a model to review actions if your provider doesn't offer Claude Sonnet 5, the default classifier, or a model policy excludes it. The same holds when the unavailable or excluded model is the one in `ANTHROPIC_DEFAULT_SONNET_MODEL`. Claude Code then classifies with the model the session itself runs on, or with an Opus model when the session is a Fable session. This substitute is called the fallback model.